An app built on the Zoom Apps SDK can tell that it is in Zoom Mail when the `runningContext` value it receives equals "mailTab". If setup throws instead, the example in the Zoom plugin for Claude's Zoom Mail reference logs "Not running inside Zoom client:" along with the error. Both outcomes come from the initialization call, `sdk.config()`, where `sdk` holds `window.zoomSdk`. That example requests one capability and version `'0.16'`:

```javascript
const configResponse = await sdk.config({
  popout: true,
  capabilities: ['insertContentToMailActiveEditor'],
  version: '0.16'
});
```